`REGISTRY` and `TAG` are the shell variables that name the images in a Kubernetes install of self-hosted Claude Managed Agents. You build the images yourself and push them as `$REGISTRY/cma-server-image:$TAG`, `$REGISTRY/cma-dispatcher:$TAG` and `$REGISTRY/cma-sandbox:$TAG`. The cluster must be able to pull from `REGISTRY`, and the same value goes in the chart setting `image.registry`. `TAG` is the release version after the `v` in the archive's name, since both Helm charts look for that tag.

```bash
REGISTRY=us-docker.pkg.dev/my-project/cma
TAG=1.2.3
```